**An earlier approval that carried over to a timed run**

Gwen, an executive assistant, once chose **Allow for all tasks** for a Microsoft 365 write tool in the Claude tab. Later her 7:00 AM Claude job used that tool without asking, and she asked her administrator, Sam, whether something was broken.

Nothing is broken. In the Claude tab of Claude Desktop on third-party (3P) 20.12914.0 or later, a user's **Allow for all tasks** approval for one of these Microsoft 365 write tools also covers runs of scheduled tasks, the prompts that a user saves with a schedule.

Sam can end that carry-over with either of two settings. The approval doesn't cover scheduled runs if he sets `mcpScheduledTaskApprovalLifetimeDays`, or if he sets `mcpPersistentAlwaysAllowEnabled` to `false`. With neither in place, Gwen's single approval keeps answering her unattended runs.